Subtitle translation for a film archive runs as one long Claude API conversation per reel, and the developer wants to move a reel from `claude-fable-5` to `claude-fable-5-1` for slang-heavy scenes, then back, then forward again. Each request replays earlier `thinking` blocks, the reasoning that the models returned on previous turns. She fears that one of these hops will be rejected and kill the job.

As of 2026-09-03, none of them is. An upgrade, a downgrade and a round trip back to the original model all return HTTP 200. She changes the request's `model` field and sends the history intact. The direction only decides which reasoning is used: Claude Fable 5.1 reads Claude Fable 5's blocks, while Claude Fable 5 cannot read Claude Fable 5.1's blocks, so the API leaves those out of that call. Anthropic's Preserved thinking page states the current rule.